**I assumed the eval report from the claude-api skill embeds every attachment. Why are my bigger files showing up as links?**

Embedding depends on size. In the skill's full eval viewer, built by `build-report.mjs`, attachment files under about 2 MB are inlined into `report.html`. Larger files stay as download links. An attachment here is an artifact recorded on a result row or trace turn, such as an input PDF or a generated plot, with a `ref` path relative to the eval's flow root. A small screenshot therefore ends up inside the HTML, while a 10 MB PDF remains a link to the file. All of this applies to the full viewer only, since the lite report from `build-report-lite.mjs` doesn't render attachments at all.